The board of a medical equipment maker asks its general counsel, Tomás, a short question: under the EU AI Act, what kind of company are we? The ai-inventory skill in the ai-governance-legal plugin (Anthropic's claude-for-legal repository) is built around the view that no single company-wide label exists. Its core idea is that "role and tier are per-system, not per-company."

The role describes what the organization does with a given system, and the tier is that system's risk category. One organization can be a provider of System A, a deployer of System B and an importer of System C. According to the skill, each combination triggers a different set of obligations under the AI Act.

Tomás would therefore record each system separately in the inventory and classify each one on its own, so that the assessments are tracked where they can be found.